**How to create a verification loop in Claude Code**

A verification loop has Claude check its work and attempt fixes before responding. Delba de Oliveira of the Claude Code team gave a six-step process in a July 22, 2026 article and described it as consistent whatever the task or environment.

1. **Choose the target.** Pick the manual follow-up you did most often this week.
2. **Try what exists.** Run the built-in `/verify` skill first, which builds, runs and observes the changes in your application, and see whether it helps.
3. **Write it down.** Describe the procedure in plain English, as you would for a new teammate on day one.
4. **Make it a skill.** Hand the text to skill-creator, a plugin that has Claude interview you, or drop the markdown file into `.claude/skills/` yourself.
5. **Test it.** Invoke it on a new task, confirm that the check runs as part of the output, and iterate if needed.
6. **Extend it.** Experiment with skill chaining, in which one skill calls another at its end, to build an end-to-end verification flow.

Suppose the recurring follow-up is linting new components. The check can be embedded, meaning appended to the body of the skill that produces them. De Oliveira's scaffold-component skill ends this way:

```
After creating the component file, run eslint on it and
address any errors before reporting completion.
```

Step 5 then amounts to requesting a fresh component and watching for eslint. If the step never appears, look at the skill's description and earlier instructions, which aren't pulling the appended check in.

De Oliveira's argument for the effort is that the more you encode for Claude to follow, the more often its response lands closer to what you want on the first try, leaving attention free for work that no skill can write down.